**What do science standard codes look like in the Learning Commons lookup that k12-lesson-plan-creation does?**

They are NGSS Performance Expectation codes, for example `MS-LS2-3`, `3-LS1-1` or `HS-PS1-1`. The `k12-lesson-plan-creation` skill in Anthropic's k12-teacher-skills repository resolves a science standard through the Learning Commons Knowledge Graph by calling `find_standard_statement` with `academicSubject="Science"`. A search by code takes this form:

```
find_standard_statement(code="MS-LS2-3", academicSubject="Science")
```

Claude is then told to place the statement text in Section 1 of the lesson plan verbatim, exactly as written, with no rewording.